The `iss` claim of a Claude Managed Agents workload authorization grant (a short-lived agent JWT, in beta) must exactly match a customer issuer that you stored, meaning the Anthropic URL that identifies the organization running the agents. Consider also requiring the `tenant` claim to match that customer. Managed Agents uses a unique issuer URL for each customer, but some other issuers serve many customers and distinguish them by `tenant`.